**Sharing a Claude skill with FP&A**

*I want our FP&A analysts using my variance-commentary skill in Claude, but I'm worried they'll tweak it and the format will drift. Can I share it, and can they edit it?*

You can share it on Team and Enterprise plans, unless sharing is off for your organization. A skill packages your process, so analysts in financial planning and analysis can run it on their own cost centers and get commentary in the same format. Your worry about edits doesn't apply: colleagues can turn on a shared skill and run it, but they can't change it.